Leo runs finances for a nonprofit theater and notices that a closing paragraph goes missing. The raw reply from Claude has an analysis, a plotting script, and then a few sentences about reading the chart, yet his printout stops after the analysis.

The cause is the Python helper he borrowed, `extract_code_and_response`, from the Claude Cookbook recipe "Using Haiku as a sub-agent" (March 13, 2024). It splits a response at the `<code>` and `</code>` tags. When both are found, it builds the prose portion with this line, where `start_index` is the position of `<code>`:

```python
non_code_response = response[:start_index].strip()
```

That slice ends at the opening tag. Text written after `</code>` appears in neither returned value, since the code portion stops at the closing tag. The trailing sentences still exist in the original response string that Leo passed in, so he can read them there.